Kwame chose a `[1m]` model in Claude Code on purpose, since he wants the 1M-token extended context window for a sprawling legacy codebase. He saw `Usage credits required for 1M context`, ran the `/usage-credits` command that the message named, and kept typing in the same session. The context still seems standard-sized.

Running `/usage-credits` turns on metered billing for the 1M variant on Pro, Max, and Ultra. On Team and Enterprise it requests usage credits from the admin instead.

Kwame missed the last step. Once usage credits are on, he has to restart Claude Code or start a new session, whichever the message says. Until then, the session stays at the standard context limit, which is what he is seeing. This route applies where the error message names `/usage-credits`.